A reporting job that looks at Claude Managed Agents sessions without holding a stream open still has access to their accumulated tokens, cost and active time. Those totals are published in the `session.usage` event, but they are also kept on the session itself. The job reads the session object and takes the figures from its `usage` field, where the same cumulative values live.